Hook code in the Claude Agent SDK for TypeScript that wants the model or the context window can look for them in its input from release 0.3.345 on. That release put `model` and `context_window` on `BaseHookInput` as optional fields, so either may be absent. It also extended the `Settings` type with two entries, named `sandbox.allowManagedExcludedCommandsOnly` and `permissions.webFetchAllowRulesSkipAsk`.